# Questions from Claude Team and Enterprise members about sharing chats

**Why can't I invite a client to view my Claude chat?**
On Team and Enterprise plans, sharing is confined to your organization unless an admin has turned on the setting Share chats externally. A public link isn't a workaround, because these plans don't have public links.

**My new coworker has just joined the company. Why can't I invite them?**
What counts is membership in your Claude organization. Until the coworker is a member, Claude treats them as an outside person, and they can be invited only when Share chats externally is on.

**Our admin can't find Share chats externally. Where is it?**
It may not exist for you. HIPAA-ready organizations and organizations that use customer-managed encryption keys don't get this setting, and its absence from the admin's screen means it isn't available for the organization.

**What will the people I invite actually see?**
They get a snapshot of the chat as of the moment you shared it: all messages to that point, any artifacts, and your name as the sharer.

**Are my attachments included?**
That depends on where the share goes. Files you attached are hidden from invited people unless the sharing was done within your organization.

**Does data from my connected tools show up?**
Raw data from connectors or MCP tool calls is not shown. Recipients see only Claude's final responses.

**How do I check what I have already shared?**
Open Settings > Privacy and find Shared chats. The list shows every chat you shared along with its date and who can access it, and each one can have sharing turned off from there.